The `mining` skill in Agent Battle, Anthropic's workshop demo where a Claude Managed Agents agent plays Minecraft, points out that diamond ore goes by two block names. Below y=0, it says, the ore is almost always `deepslate_diamond_ore` rather than `diamond_ore`. Its instruction to the agent is to search for both names when looking for diamonds.